**Q: I assumed that redacting a header in the self-hosted Agent Proxy scrubs it from the request itself, so Anthropic can never see it. Is that right?**

No. In Claude Code's self-hosted Agent Proxy, redaction affects the check, which is the description of a request that the proxy sends Anthropic before forwarding it. The values in the forwarded request stay unchanged, so the destination host receives the real ones.

That matters when the destination is one of Anthropic's own hosts. In that case the real values of what you redacted still reach Anthropic or the provider that serves the site. For example, a third-party provider serves `code.claude.com/docs` and `claude.com/docs`, so it receives the unredacted values in requests to those sites.